**How to review an MCP server's tools before release**

These steps check an MCP server against the best practices reference that ships with the mcp-builder skill in Anthropic's anthropics/skills repository on GitHub.

1. **Read the server's name.** Confirm that it contains no version number, that it describes the service being integrated, that it is general, and that someone could easily infer it from the task description.

2. **Read each tool name for its action.** Names should be action-oriented and start with verbs such as get, list, search or create. Flag any generic name, because it could conflict with a tool on another server.

3. **Compare each description with the tool's behavior.** A description must precisely match actual functionality, and it must describe that functionality narrowly and unambiguously. Check as well that each operation is focused and atomic.

4. **Look for the annotations.** Annotations help clients understand how a tool behaves. The four to provide are `readOnlyHint`, `destructiveHint`, `idempotentHint` and `openWorldHint`. The reference cautions that they are hints and offer no security guarantee.

5. **Request JSON output.** All tools that return data should support both JSON and Markdown. With `response_format="json"`, expect machine-readable structured data meant for programmatic processing, including all available fields and metadata, with consistent field names and types.

6. **Inspect how inputs are handled.** Schema validation with Pydantic or Zod should cover all inputs. File paths should be sanitized to prevent directory traversal, URLs and external identifiers validated, parameter sizes and ranges checked, and system calls protected against command injection.